A research manager at an academic medical center needs one term for everything her team plans in advance so that a trial is run, and its data handled, according to the rules. The term is quality assurance (QA). The Phase 2 and 3 protocol template in the clinical-trial-protocol skill, in Anthropic's anthropics/healthcare repository, cites the definition from ICH E6 Section 1.46: "All those planned and systematic actions that are established to ensure that the trial is performed and the data are generated, documented (recorded), and reported in compliance with ICH GCP and the applicable regulatory requirement(s)." ICH E6 is the International Conference on Harmonisation's Good Clinical Practice (GCP) guidance. The definition covers both how the trial is performed and three stages of its data: generation, documentation and reporting.